**The dashboard didn't move, and that is expected**

A developer adds a hard time limit to a Claude API agent that writes sports match recaps, placing it comfortably above normal run times. A week later the median chart is flat, and a teammate suggests removing the limit as useless.

That limit is a stop, enforced from outside the model. A task timeout, a cap on calls and `max_tokens` are all stops. Set above what healthy tasks need, a stop rarely moves p50 (the median task time) or p90 (the 90th percentile), since healthy tasks finish before reaching it.

Such a stop is judged on the worst case. The useful comparison is the longest tasks before and after the change, alongside how often the stop fired, because each firing costs an answer. Shortening the typical recap calls for other levers, such as effort or model selection.